The concept-map template of the Playground plugin's playground skill lists five example topics. A codebase architecture map covers modules, data flow and state management. Framework learning covers how React hooks connect or Next.js data fetching layers. System design shows services, databases, queues and caches and how they relate. Task decomposition runs from goals to sub-tasks, with dependency arrows and knowledge tags. An API surface map shows endpoints grouped by resource, shared middleware and auth layers.